**Separate scopes for projects, preferences, and session metadata?**

*I'm looking at the scope list for a Claude Compliance Access Key and see nothing named for projects or user preferences. Is the user data scope just chat history?*

It covers far more than chat history, and those items all fall under it. `read:compliance_user_data` grants read access in the Compliance API to:

- user chats and messages
- files
- projects
- session metadata and session transcripts
- organization users
- user preferences
- group members

One scope therefore serves your projects, preferences, and session metadata calls. The breadth is also the risk, because the key can read every chat, file, project, and transcript in the organizations it covers, including content the primary owner has not seen.